**Anatomy of a truncated advisor result**

When an executor model calls the Claude API's beta advisor tool (`advisor_20260301`), the stronger advisor model's guidance comes back in an `advisor_tool_result` block. The block below came from a call that ran out of room under a `max_tokens` cap set on the tool definition:

```json
{
  "type": "advisor_tool_result",
  "tool_use_id": "srvtoolu_abc123",
  "content": {
    "type": "advisor_redacted_result",
    "encrypted_content": "EqQBCkYIBRgCIiQ3YTAwMjY1Mi1mZjM5LTQ1NGUtODgxNC1kNjNjNTk1ZWI3Y...",
    "stop_reason": "max_tokens"
  }
}
```

The `type` inside `content` marks the encrypted variant, in which the advice arrives as `encrypted_content`. The neighboring `stop_reason` field still reports the truncation. It appears on both result variants, encrypted `advisor_redacted_result` and plaintext `advisor_result`, for every advisor model.

A second signal lives in the advice itself. The API appends a notice of the form `[Advisor output truncated at max_tokens=2048.]`, with your own cap as the number, so the executor has the truncation notice in its context. A client can read this notice too when the result is a plaintext `advisor_result`. Neither signal is produced unless the tool definition sets `max_tokens`.

On seeing `"stop_reason": "max_tokens"`, an application has two options: raise the cap, or let the executor go on with partial guidance. For calls that finished, `output_tokens` on the matching `advisor_message` entry in `usage.iterations` shows how much margin remained.

How often such a block appears depends on the cap. In Anthropic's hard reasoning benchmark (n = 40 per configuration), a cap of 1024 truncated about 10% of calls at a mean of ~370 to 480 tokens, and 2048 truncated ~0% at ~630 to 840. Uncapped output averaged ~4,200 to 5,900 tokens. Accuracy differences stayed within noise at that sample size, so validate on your own workload.